**The `@anthropic-ai/sdk` package**

`@anthropic-ai/sdk` is the npm package name of the Anthropic TypeScript SDK, the library used to call the Claude API from TypeScript code. It is installed with one command:

```bash
npm install @anthropic-ai/sdk
```

Installation follows two earlier setup steps: getting an API key from the Claude Console at platform.claude.com and storing that key in a `.env.local` file. Once the package is present, code can import `Anthropic` from it, create a client and call `messages.create`.